As a feature of Claude Managed Agents, dynamic workflows let an agent write a program that runs many agents and start runs of it. Their status is beta without exception. That holds across models, from `claude-haiku-4-5-20251001` to `claude-fable-5-2`, and across the platforms that offer the feature: the Claude API, Claude Platform on AWS, and Claude Models on Google Cloud (Anthropic managed).